A developer building a museum's collection-search assistant has just started her tunnel containers with `docker compose up -d`. Before wiring in the real catalog server, she wants proof that a request from Claude can travel all the way to her host.

MCP tunnels on Claude Platform, in research preview, are verified end to end by calling an upstream MCP server from Anthropic's side. An upstream MCP server is one that the tunnel's proxy forwards to, and it can be attached to a Managed Agent or the Messages API. Her proxy config maps a subdomain to the sample server:

```yaml
routes:
  echo: http://hello-mcp:9000
```

With that `echo` route, the routed URL to call is:

```
https://echo.<your-tunnel-domain>/mcp
```

She fills in her own tunnel domain, which has the form `abcd1234.tunnel.anthropic.com`.